**Worked example: deleting a project in the new unified Claude experience**

Dana belongs to an Enterprise organization that has Chat and Cowork unified (the admin name for the new unified Claude experience) turned on and custom data retention set. In December 2026 she deletes a project named Spring Launch. Here is what happens to each item.

**Three conversations in the project.** They are deleted with it. They would also have been removed once the project and all its conversations had been inactive for the project's retention period.

**Project memory.** It is deleted with the project, which would also hold if the project data retention period had triggered the deletion. Dana's account memory is separate and follows the custom data retention setting for chats.

**A spreadsheet Claude gave her in November 2026.** Almost all files Claude hands over in a conversation on or after October 8, 2026 are deleted with that conversation, so this one most likely goes, unless another conversation or project in the organization uses it. A document from September 2026 is older than the cutoff and may remain.

**A private artifact Claude created in one conversation.** It follows the organization's retention periods for private and shared artifacts, or its period for all data, and not the conversation's. Had Dana published it with a public link, those periods wouldn't delete it.

**A Research report.** This kind of artifact is an exception and is deleted with its conversation, as are artifacts in some older conversations.

**A scheduled task created from one conversation.** It keeps running, because custom data retention covers neither scheduled tasks nor their runs. An admin can stop it by turning off Scheduled tasks in Organization settings.